**Our app sends detailed engineering drawings and asks for very long written analyses. What image and output limits did Claude Opus 4.8 ship with?**

Claude Opus 4.8 (`claude-opus-4-8`) launched on May 28, 2026, and Anthropic described it then as its most capable model. Two limits matter for your workload:

- **Images:** it supported high-resolution image input of up to 2,576 pixels on the long edge, meaning the longer side of the image. Claude Opus 4.7 had the same limit, so the upgrade did not change it.
- **Output:** it allowed a maximum of 128k output tokens.